Going from an agent's name to a running session on self-hosted Claude Managed Agents takes a lookup and a create call in the `ant` CLI. First resolve the name to an ID:

```bash
AGENT_ID=$(ant beta:agents list --format raw \
  --transform 'data.#(name=="Quickstart agent").id' --raw-output)
```

Next, with `ENVIRONMENT_ID` already holding the ID of the Docker Compose stack's `compose-sandbox` environment, start the session and save what identifies it:

```bash
SESSION_ID=$(ant beta:sessions create --agent "$AGENT_ID" \
  --environment-id "$ENVIRONMENT_ID" --transform id --raw-output)
```

The two IDs travel in the `--agent` and `--environment-id` flags of `ant beta:sessions create`.